**Comparing five components of the production-ready agent stack**

In "Don't let infrastructure slow down your agent build" (December 14, 2026), Anthropic's Alexander Bricken writes that an agent is production-ready when it "reaches systems through one governed route, records a transcript of every run, and has quality eval results on realistic business data." Five of the stack's seven components route, run, record, score and release the agent, and the table sets their jobs side by side.

| Component | Main job | Role across evals and production |
|---|---|---|
| MCP gateway | Gives the agent one governed way to reach systems | Decides whether a call goes to a frozen copy of data or to production |
| Agent runtime | Runs the agent at scale | Runs it the same way in evals and in production |
| Observability platform | Keeps every transcript, recorded with the versions that produced it | Lets experts read transcripts and say what went wrong, during evaluations or in production |
| Evaluation harness | Runs every task through the agent, grades the results and reports a score | Can gate each release and score the agent in shadow mode |
| Agent release CI/CD pipeline | Runs newly tagged agent versions against regression eval sets | Acts before release and promotes only agents that pass the thresholds the team has chosen |

Shadow mode means the agent runs alongside the human process without making real decisions.

The gateway supplies the single governed route in the definition, and the observability platform keeps the transcripts. The harness and the pipeline differ in emphasis: the harness produces scores, while the pipeline promotes a newly tagged version only if it passes the thresholds.